Only rarely does a task arrive where speed and token count are both irrelevant. For that case, or for an experiment meant to show the upper limit of Claude Fable 5.2's ability, the effort setting, which governs how much the model thinks, has a top level called `max`. Open-ended work like mathematics or scientific discovery is where choosing it makes the most sense. Expect slow turns and token use far beyond what `xhigh` requires.